Jonas maintains a dashboard for a travel agency's booking agent. He already gets early previews of the agent's replies, but he also wants an early sign when the agent starts reasoning, and that sign never shows up.

On Stream Session Thread Events, the beta Managed Agents endpoint of the Claude API that streams one thread, previews are sent only for the event types that the request names. The `event_deltas[]` query parameter accepts one or more types and may be repeated. Two values are allowed: `"agent.message"` and `"agent.thinking"`. Jonas asked only for the first, so he repeats the parameter to add the second.

```bash
curl -g "https://api.anthropic.com/v1/sessions/$SESSION_ID/threads/$THREAD_ID/stream?event_deltas[]=agent.message&event_deltas[]=agent.thinking" \
    -H 'anthropic-version: 2026-10-21' \
    -H 'anthropic-beta: managed-agents-2026-04-01' \
    -H "Authorization: Bearer $ANTHROPIC_API_KEY"
```

Here `-g` stops curl from expanding the brackets. The `agent.thinking` preview is start-only, and all deltas are best-effort.